**I run three Claude Code self-hosted orchestrator replicas and sum their pending sessions. The total looks triple what it should be. Why?**

Every replica reports the same environment-wide number, so adding them counts it three times. Two orchestrator series are aggregates that are identical on each instance:

- `claude_code_self_hosted_orchestrator_pool_pending_sessions` is the total number of sessions waiting on a runner for the environment.
- `claude_code_self_hosted_orchestrator_pool_active_sessions` is the number of sessions currently assigned to an alive runner in the environment.

Take `MAX` across instances rather than `SUM`:

```
max(claude_code_self_hosted_orchestrator_pool_pending_sessions)
```

In these names, `pool` means the environment. The orchestrator is the optional process that starts runners as sessions queue in a self-hosted environment (public beta, Team and Enterprise plans).